Yuki, a QA lead at an online furniture shop, has typed a dozen test questions for the team's Claude-based assistant and has run out of ideas. She wonders whether she must write every one herself and how many a serious test uses.

Her list is an evaluation dataset, the set of sample inputs that a prompt evaluation workflow merges into a prompt to measure how well it performs. Such a dataset can be assembled by hand or generated using Claude, so Yuki can keep her dozen questions and have Claude produce more. On size, real-world evaluations might have tens, hundreds or even thousands of records. A much smaller set still works for learning the process: the Claude Academy course "Claude with Google Cloud's Vertex AI" demonstrates the workflow with just three questions.